The `agent` field of a scheduled deployment in Claude Managed Agents (beta) names the agent that each cron firing runs, and it is also the way to change versions. A deployment keeps its agent version even when the agent itself changes. Updating the deployment with the same agent ID in `agent` moves it to that agent's latest version.